**Claude Fable 5.1 narrates less during long tool-calling turns**

Claude Fable 5.1, by default, produces fewer updates for the user while working through a long series of tool calls than Claude Fable 5 does. Two factors strengthen the effect: a higher effort level and a longer tool chain. On the user's side it appears in two forms. The agent can stay quiet for minutes at a time, or its final message can describe only the last step and omit the rest of the task.